**How Claude Code identifies a skill and decides when it applies**

A skill in Claude Code is a `SKILL.md` file whose YAML frontmatter sits above Markdown instructions. Several frontmatter fields govern how the skill is labelled and who can start it.

The optional `name` field supplies the command name that appears in the `/` menu. Without it, the name of the skill's directory is used. The `description` field is the only one that is recommended. It states what the skill does and when to use it, and Claude reads it to judge whether the skill fits the task. When no `description` is given, Claude Code takes the first non-empty line of the Markdown content instead.

Trigger phrases and sample requests can go in `when_to_use`, which is appended to `description` in the skill listing. To reduce context usage, the listing cuts the two combined texts at 1,536 characters, so the most important use case belongs at the front.

```yaml
---
name: api-conventions
description: API design patterns for this codebase
when_to_use: When adding or changing an endpoint
paths: "src/api/**/*.ts"
user-invocable: false
---
```

The `paths` field ties activation to files. It takes glob patterns as a comma-separated string or a YAML list, in the format used by path-specific rules. The patterns are relative to your primary working directory, although some cases use Claude's current directory.

The last line marks this skill as background knowledge. `user-invocable` defaults to `true`. With `false`, only Claude can invoke the skill: it disappears from the `/` menu, and typing `/api-conventions` does not run it.